**Near the memory limit versus over it**

Claude Code responds in two ways as the auto memory index grows. A write that approaches 200 lines or 25KB without passing the limit earns a gentler reminder to compact the file, and a write that passes it earns an error. That error is addressed to Claude once the write has happened and never shows up as a terminal banner, so the transcript may be the only place a user sees that `MEMORY.md` is over its read limit.